**Nutrient DWS: a local document-processing extension for Claude Desktop**

Nutrient DWS is a plugin listed on the Claude marketplace. Its listing summarizes its purpose in one line: "Process, sign, redact, and transform documents from Claude Desktop using Nutrient." Claude Desktop is the application from which the user works, and Nutrient is what the plugin uses to carry out the document work.

Two points in the listing describe how the plugin is built. The first is that Nutrient DWS is a local Claude Desktop extension for document processing with Nutrient. The second is that it runs as a stdio MCP server. MCP stands for Model Context Protocol, and an MCP server is a program that offers tools to an application such as Claude Desktop. The term stdio, short for standard input and output, names the channel over which this server communicates.

File handling follows the same local design. On the input side, the extension reads files from a sandbox directory, which is a folder set aside for the extension to work from. The user selects that directory. On the output side, the extension writes its processed results back to local output paths. A document handled by Nutrient DWS therefore begins as a file in the user-selected sandbox directory, and the processed, signed, redacted or transformed result arrives as a file at a local path.